A cloud engineer at a travel-booking company has finished making an encryption key for a Claude itinerary planner. She sends the Claude admin the key's short name, and he replies that he needs something longer.

Adding a Google Cloud KMS key in Claude as a customer-managed encryption key (CMEK) takes the key's full resource name, which spells out its project, location, key ring and name:

```text
projects/<your-project-id>/locations/<region>/keyRings/<your-keyring-name>/cryptoKeys/<your-key-name>
```

She does not need to assemble it by hand. On the key ring details page in the Google Cloud console, the key's **Actions** menu has **Copy resource name**. The gcloud CLI prints the same value:

```bash
gcloud kms keys describe <your-key-name> \
  --project=<your-project-id> \
  --location=<region> \
  --keyring=<your-keyring-name> \
  --format="value(name)"
```

On Claude Platform, the admin pastes it into **Key resource name** when adding the key in the Claude Console.